For PowerPoint, Excel, Word, or PDF documents, a Claude API developer can use Skills that need no upload, since every user has access to them and Anthropic handles their upkeep. Their IDs are the short names `pptx`, `xlsx`, `docx`, and `pdf`. These pre-built Agent Skills are called Anthropic Skills and carry `"type": "anthropic"`. The Python SDK argument below selects the Word one, for use alongside the code execution tool:

```python
container={"skills": [{"type": "anthropic", "skill_id": "docx"}]}
```